The "Not in Common Room" output of the contact-research skill (Common Room plugin, anthropics/knowledge-work-plugins) is a short format for someone who has no record in the workspace but was found in Prospector, Common Room's lookup data for people and companies outside the workspace. It shows only fields that were returned and finishes with an offer to save the person.

```
## [Name] — Prospector (not in your workspace)

**Person:** [role, company — only fields returned]
**Company:** [employees, sub-industry, technologies, location — only fields returned]

**Next step:** "Want me to save [Name] as a contact in Common Room?"
```